Yuki, a team lead, moved the rule `Edit(/src/**)` from her project's settings into a shared file that she loads with a command-line flag. It stopped matching the project's source folder.

In Claude Code, a pattern with one leading slash anchors at a directory tied to where the rule is defined, so moving it can change its meaning:

| Defined in | `/path` resolves to |
| :- | :- |
| `.claude/settings.json` (project) | `<primary working directory>/path` |
| `.claude/settings.local.json` (local) | `<primary working directory>/path` |
| `~/.claude/settings.json` (user) | `~/.claude/path` |
| File passed with `--settings <file>` | `<directory of file>/path` |
| CLI flags or session rules | `<primary working directory>/path` |

Yuki's rule now points to a `src` folder beside the file she passed with `--settings`. Returning it to project settings restores the original match. A rule added through `/permissions` follows the row for whichever settings file she saves it to.